The professor running a civil rights clinic has cases in both Illinois and federal court, and he wonders whether he has to build a separate federal deadline reference from nothing. In the Claude for Law School Clinics plugin he does not. Its plausibility bands, the typical ranges behind the `/legal-clinic:deadlines` checks, include a federal table that is always loaded alongside any state's table. In `legal-clinic/references/plausibility-bands/IL.md`, the five federal rows already contain ranges: the civil answer, the Rule 12 motion, the civil notice of appeal, Rule 4 service of process and the asylum one-year filing rule. The Illinois rows are the ones still marked `[FILL IN]`. Filled-in does not mean verified, though: the federal citations are `[model knowledge — verify]` too, unless replaced with a connector-retrieved or supervisor-provided source.